A user on a third-party (3P) deployment of Claude Desktop who wanted to see usage split by model family could do so from v1.18286.0, dated 2026-07-02. Alongside that breakdown, the release brought usage tips and source attribution to the same place. All three items appeared on the `/usage` card.